A computer science student wants to see a sample support chatbot running on her laptop tonight, and she needs the order of steps from download to browser.

For the Claude Customer Support Agent, a quickstart in Anthropic's anthropics/claude-quickstarts repository, local setup takes five steps. She first clones the repository. Next she installs dependencies, which requires Node.js 20 or later:

```
npm install
```

The third step is setting up environment variables in a `.env.local` file in the root directory: `ANTHROPIC_API_KEY`, `BAWS_ACCESS_KEY_ID` and `BAWS_SECRET_ACCESS_KEY`. These hold her Claude API key and her AWS credentials, since the app uses Claude for chat and Amazon Bedrock for knowledge retrieval. She then starts the development server:

```
npm run dev
```

Finally she opens http://localhost:3000 in her browser to reach the chat interface.